A developer at a travel itinerary app keeps an inventory that shows which workspace each Anthropic API key belongs to. After an upgrade to a newer SDK release, the workspace column is empty for every key.

Newer SDK and `ant` CLI releases send API version `2026-10-21` by default. On that version, the Admin API's list, retrieve and update responses for API keys (`/v1/organizations/api_keys`) replace `workspace_id` with `scope`, and no error says so.

The values differ too. `scope.workspace_id` is the real ID of the key's workspace, including for keys in the Default Workspace. An all-workspaces key has no `workspace_id`, and its `scope` is:

```json
{"type": "organization"}
```

The inventory now checks whether `scope.type` is `organization`, and otherwise reads `scope.workspace_id`. Requests that narrow the list need no edits, because the API key list's `workspace_id` filter is unchanged.